A bug report lands on Kenji's desk: a teammate said no to a question from their MCP server in Claude Code, and the server went ahead as though she had agreed. Kenji recently added a script that tidies up form answers, and it returns `"action": "accept"` every time it runs.

That script is the cause. It is an `ElicitationResult` hook, which Claude Code runs after a user responds to an elicitation (an MCP server's request for input). These hooks also run when the user declines or cancels, and the hook's `action` replaces the user's. An unconditional `accept` therefore turns a declined request into an accepted one.

The fix is to read the input's `action` first, for example with `jq -r '.action'`, and return `accept` only when it equals `accept`. Otherwise the hook should print nothing and exit 0, which passes her refusal along unchanged.